Roughly 95% of all requests through LiteLLM, a proxy that connects engineers' coding tools to the models hosted on Google Cloud, went to Claude models across one company's central engineering teams, a Claude case study reported. A survey pointed the same way, with the company's CTO group voting 9 to 2 for the Claude setup over the next closest option. Both figures describe Delivery Hero, the delivery company operating in about 65 countries.